Marta is the only lawyer at a logistics company, and she wants one place that records every AI tool the business runs and how each one stands under the EU AI Act. The `/ai-inventory` skill, part of the ai-governance-legal plugin in Anthropic's claude-for-legal GitHub repository, keeps that record system by system.

For each system it tracks a role: provider, deployer, importer, distributor, authorized representative or product manufacturer. It also tracks a risk tier: prohibited, high-risk, limited, minimal, GPAI (general-purpose AI) or GPAI+systemic.

Marta can reach the skill with ordinary phrases. Its description lists "ai inventory", "add an ai system", "what systems do we have", "classify this ai system", "eu ai act register" and "ai system registry" as triggers. Like everything the plugin produces, the results are drafts for attorney review.